**Seeing which folder a recursive delete runs in**

A command such as `rm -rf build` uses a relative path, so what it deletes depends on the folder it runs in. Claude Code 2.1.353, released on December 18, 2026, started displaying that folder when two conditions held: the `rm -r` stood on its own, and its path was relative. The folder appeared in the Bash permission prompt.